How many people entered a GoHighLevel workflow, how many finished, replied or left, and which steps are failing and for what reason: these are the performance questions a user may have about a workflow. In the Claude marketplace plugin Workflow Builder for GoHighLevel, the skill that answers them, including a question about how many people the workflow reached, is check-automation-results.